**Q: Does setting `billing_policy` on a token count do anything? I was hoping a successful count would prove that the customer can be billed.**

It does nothing there. The Claude API's token counting endpoint, `/v1/messages/count_tokens`, accepts `billing_policy` when the request has the `user-profiles-billing-2026-10-01` beta header, and then ignores it. The field has no effect on the counting request.

`billing_policy` belongs to Linked billing, the beta Claude Platform OAuth feature in which your back end marks requests for a linked customer's Claude organization to pay. Since the counting endpoint ignores the field, a successful count tells you nothing about whether that customer can be billed. The practical benefit of the endpoint accepting the field is that you can leave it in the request body when you count tokens.